Product blurbs for a furniture store are two sentences long, so the developer told Claude Opus 5 to skip its reasoning, capped the output tightly and read the first item of each response. On Claude Fable 5.2 the same request is rejected.

The cause is `thinking: {type: "disabled"}`. Claude Opus 5 accepts it at an effort level of `high` or lower. Claude Fable 5.2 always uses adaptive thinking, in which the model decides when and how much to think, and it returns a 400 error for that setting at every effort level.

Three edits complete the move:

- Delete the field and hold down token spend with a lower `effort` level. The default is `high`.
- Revisit `max_tokens`, since it covers thinking plus the response text.
- Replace `content[0].text` with code that picks blocks by `type`, because `thinking` blocks come first.